Priya leads a Model Context Protocol (MCP) SDK that is stable and actively maintained, but her team has decided it will never implement a few protocol features. She worries that the middle rank is only open to projects promising to reach the top.

SEP-1730, the MCP SDK tiering proposal created on 2025-10-29, leaves room for her case. A Tier 2 SDK ("commitment to be fully supported") normally publishes a roadmap showing intent to achieve Tier 1 ("fully supported"). An SDK that will remain in Tier 2 indefinitely publishes a transparent roadmap instead, covering the direction of the SDK and the reasons it is not feature complete.

Either way a roadmap must be published, and the other Tier 2 requirements, including passing 80% of conformance tests, still hold. SEP-1730 is Final and historical; the current MCP specification and changelog are authoritative for later changes.